`Content = resp.Content` looks like the obvious way to put Claude's answer back into the history of an aquarium maintenance chat, yet the C# compiler refuses the assignment on the beta Messages endpoint.

Responses and requests use separate block types in the Anthropic C# SDK. `BetaMessage.Content` holds `BetaContentBlock` values, while request content is made of `BetaContentBlockParam` values, and the first is not assignable to the second. C# has no `.ToParam()` method to bridge them either.

The conversion goes through the block's JSON: `new BetaContentBlockParam(block.Json)` produces a request block from a response block. Applied across a reply from `client.Beta.Messages.Create(...)`, it looks like this:

```csharp
using System.Linq;
using Anthropic.Models.Beta.Messages;

var content = resp.Content
    .Select(block => new BetaContentBlockParam(block.Json))
    .ToList();
messages.Add(new BetaAssistantMessageParam { Content = content });
```

Wrapping the JSON also keeps any thinking and compaction blocks intact.